Giving a self-hosted Claude Managed Agents session a memory store takes a worker that fetches the store into the container at `/mnt/memory/...`, syncs any edits back, and exits. The Python SDK's `EnvironmentWorker` does that job, running in each session's container while the host keeps the `ant` CLI poller from the baseline `docker/` demo. Anthropic's claude-quickstarts repository shows this arrangement in the `docker-memory/` demo of its self-hosted sandboxes directory.